# Checklist before you save a Security posture attestation

Use this list on the Security posture page in claude.ai Organization settings, which rates Claude settings against Anthropic's recommended controls. An attestation is your recorded statement about one control.

**Is the control in place today?**
Only Completed (`completed`) says that it is. If the honest answer is no, choose between the other two values.

**If it is missing, has the organization accepted the risk?**
Accepted risk (`accepted_risk`) and Failed (`control_failed`) both declare the control not in place. Accepted risk also declares that the organization accepts the risk, and Failed makes no such statement.

**Do you know how the choice will be counted?**
A control is Passed (`passed`) when it meets the recommended value, or when a Completed or Accepted risk attestation is in effect. Selecting Accepted risk on an automatic or manual control therefore moves it to Passed while the control itself is still absent. Tell anyone who reads the Passed total as a count of working protections.

**Should the statement expire?**
Saving gives the attestation an end date 90 days after the save. You can opt to save with no end date, in which case none is set. For an accepted risk, consider what that means: no date will arrive to end the attestation that keeps the missing control at Passed.

**Is your answer ready?**
The page can ask a question and sometimes requires a reply, which it keeps as a comment of at most 2,000 characters. Colleagues who rely on Compliance API data will not see it there.